`description` is the text field of a Claude Messages API tool definition that says what the tool does. Claude reads it alongside the user's request to determine when to call the tool, so the wording influences when the tool gets called. A `get_weather` tool written for the Anthropic Python SDK states its purpose in one sentence:

```python
{
    "name": "get_weather",
    "description": "Get the current weather for a given location.",
    "input_schema": {
        "type": "object",
        "properties": {
            "location": {
                "type": "string",
                "description": "City and state, e.g. San Francisco, CA",
            }
        },
        "required": ["location"],
    },
}
```